No Kubernetes cluster exists at the garden-supply wholesaler where one developer maintains a stock-level server for Claude Enterprise. Everything runs on a single host with Docker Compose, and the `kubectl` commands that a friend sent over are useless for confirming the connection after outbound traffic moved to an HTTP forward proxy.

An MCP tunnel on Docker Compose has its own check. Run this command in the deployment directory:

```bash
docker compose logs tunnel-client | grep -E "relay authenticated|at capacity"
```

It filters the log of the tunnel client, the component that holds the connection to Anthropic. A `relay authenticated` line shows that Anthropic accepted the connect token. The check passes when those lines list your route names and no `at capacity` line appears. A client that bypasses the forward proxy passes as well, so run the tunnel client's `doctor` command to see how it connects. Afterward, test the tunnel with a tool call.